Several unlabeled identifier strings are pasted into the deployment notes of a food-bank inventory helper. The new maintainer has to work out which one tells the AI worker where to run, and she wants the Ruby setup script to print it clearly next time.

The prefix settles it: Claude Managed Agents environment IDs start with `env_`. In the Ruby SDK, `client.beta.environments.create` returns an object, and `environment.id` reads the ID from it:

```ruby
environment = client.beta.environments.create(
  name: "food-bank-env",
  config: {
    type: "cloud",
    networking: {type: "limited", allow_package_managers: true, allow_mcp_servers: true}
  }
)
puts "Environment ID: #{environment.id}" # env_...
```

That string is the value that `client.beta.sessions.create` takes as `environment_id:`, alongside the `agent:` argument that refers to an existing agent.